A production agent's behavior can change the moment a colleague uploads an update to an Agent Skill, even though nobody touched the application. This happens when requests don't say which version of the Skill to use, because they then fall back to the latest one, and an upload by any person in the workspace becomes the latest. Production deployments avoid this by pinning every Skill, which means setting `version` to a specific version instead of leaving it out.